**Getting the actual text out of a Claude response in C#**

*I assumed `response.Content` was a string I could print. It isn't. Where's Claude's answer?*

`response.Content` is a collection of content blocks, and the words are in the `Text` property of each text block. The Anthropic C# SDK gives you two ways to reach them. One unwraps every block through `.Value` and keeps the `TextBlock` instances, which requires `using System.Linq;`:

```csharp
foreach (var text in response.Content.Select(b => b.Value).OfType<TextBlock>())
{
    Console.WriteLine(text.Text);
}
```

The other loops over the blocks directly and calls `TryPickText`, skipping any block that isn't text:

```csharp
foreach (var block in response.Content)
{
    if (!block.TryPickText(out var text)) continue;
    Console.WriteLine(text.Text);
}
```

In both snippets, `response` is the result of `await client.Messages.Create(...)`.